`sshHostCommands` is a managed setting that gives Claude Desktop users SSH connections whose host comes from a command, in addition to their own connections. Desktop reads it from the managed settings file or MDM (device management) policy on the computer and ignores it in server-managed settings. It requires Claude Desktop v3.6556.0 or later on macOS or Linux, or v4.16336.0 or later on Windows, signed in with a Claude account. On Windows, Desktop must also connect through the OpenSSH client.